A bakery owner has asked for a month of social posts at once. Partway through the batch, Canva starts turning requests away because too many have arrived, and she wonders whether Claude will keep trying.

Anthropic's small-business plugin limits the retries. In the Canva Connect API reference of its canva-creator skill, `RATE_LIMIT_EXCEEDED` means too many requests; the hard limit is 100 requests per minute per token. On the first hit in a session, the skill tells Claude to wait 60 seconds and retry once, treating the error as a transient spike.

A second hit in the same session ends the retries. Claude is to stop generating, show progress, and ask the business owner how to proceed. The baker then has three choices: drop to 1 candidate design per remaining row, pause and resume in 60 minutes, or stop and move to captions with what is already generated.